`advisor_redacted_result` is the block that carries the advice when Claude Sonnet 5.6 uses the advisor tool, a beta feature of the Claude API. Its contents are encrypted, which means your application code can't read what the advisor model said. Code migrating to Claude Sonnet 5.6 that parses or displays the advice text won't find readable text in this block.